**How MCP clients present elicitation requests**

An elicitation request is a Model Context Protocol (MCP) server's request for information from the user. In protocol version `2026-07-28`, the client displays it with clear context on three points: which server is asking, why the information is needed, and how it will be used. The `message` explains the purpose, and the schema provides structure and validation, as in these form mode `params`:

```json
{
  "mode": "form",
  "message": "Please confirm your Barcelona vacation booking: flights June 15-22, beachfront hotel, total $3,000.",
  "requestedSchema": {
    "type": "object",
    "properties": {
      "confirmBooking": { "type": "boolean" }
    },
    "required": ["confirmBooking"]
  }
}
```